**I prefer clicking to scripting, so I granted Anthropic's app Reader in the Azure portal myself. Linking still ends at "Couldn't verify access". Do I rerun both commands on top?**

The manual grant may be the problem. When Anthropic's app gets the Reader role by a route other than the Verification Portal's commands, the Azure subscription can fail to verify during linking. Provided you've already waited a minute, clicked **Try again**, and ruled out the causes listed under the message, fix it in this order:

1. Delete the role assignment that you created in the Azure portal.
2. Have a subscription owner run the second of the Verification Portal's two commands again.

**Back to instructions** in the Verification Portal shows the setup again if the owner needs to see it.